**`next(...)` over `tool_use` blocks in the single-tool Claude loop**

`next(block for block in response.content if block.type == "tool_use")` returns only the first tool call in a Claude API response. The single-tool agentic loop in Anthropic's Python tutorial for tool-using agents selects its call this way. That loop also passes `tool_choice={"type": "auto", "disable_parallel_tool_use": True}` on the opening request and again on each request made inside the loop.

```python
response = client.messages.create(
    model="claude-opus-5-6",
    max_tokens=1024,
    tools=tools,
    tool_choice={"type": "auto", "disable_parallel_tool_use": True},
    messages=messages,
)
tool_use = next(block for block in response.content if block.type == "tool_use")
```